**Testing S3 transcript storage without a real bucket**

A developer who wants to check the S3 transcript adapter of the Claude Agent SDK for Python does not need a live S3 backend for the unit tests. S3 is simulated inside the test process by the `moto` library. The module that does this is `tests/test_example_s3_session_store.py`, and it exercises `s3_session_store.py`, the example implementation of the SDK's `SessionStore` protocol for S3. That example is meant to be copied into your own project, and it is not production-maintained code.

```bash
pytest tests/test_example_s3_session_store.py -v
```